`doc-flow` is a block in the html-plan plugin (anthropics/claude-plugins-community on GitHub) that shows parts and how they connect. It is limited to 12 nodes or fewer, in 2–3 columns, and is meant for cases where no main block fits. Its text defines nodes, places them in grid rows, and then draws labelled arrows between them.

```html
<doc-flow caption="Two stores feed one function.">
<script type="text/plain">
api  = API / routes.ts
db   = scheduled_messages [db]
+ wk = Worker / worker.ts [green]
| api | db |
| . | wk |
api -> db : insert
wk -> db : claim
</script>
</doc-flow>
```